**Tool use and vision quality in Claude Opus 5**

Tools raise the ceiling on vision work with Claude Opus 5. The model performs best on visual tasks when it has tools that let it analyze iteratively, crop, and visually verify its own work. Thinking, the model's reasoning before it answers, is another lever, but for vision tasks tool use is more cost-effective than thinking alone. A vision workflow on Claude Opus 5 benefits from including such tools.